Self-hosting and Legacy ZDR together form the only case in which Claude's beta agent sessions are eligible for zero data retention (ZDR). Both parts of the condition apply: the deployment is self-hosted, meaning sandboxes on your own infrastructure, and it falls under Legacy ZDR. Outside that case, Claude Managed Agents is ineligible for ZDR, and this includes agents that run in cloud sandboxes.